Only a channel stores a reply mode in Claude Tag, and no settings level passes one on. This shapes how the beta API reports the origin of that setting, which controls how Claude participates in a Slack channel. A stored mode is attributed to the channel. If nothing is stored and `include_inherited=true` is in effect, so that `settings` reflects what applies in the channel, the origin is given as `default`. The field that carries this information is `sources.reply_mode` on the channel object.